**Reviewing a PR that prints Claude responses. Why the extra `if block.thinking` on the thinking case?**

```python
for block in response.content:
    match block.type:
        case "thinking" if block.thinking:
            print(f"Thinking: {block.thinking}")
        case "tool_use":
            print(f"Tool call: {block.name}")
        case "text":
            print(block.text)
```

That guard skips thinking blocks whose text is empty, so the loop never prints a bare "Thinking:" label. The rest of this Python SDK code walks `response.content` from a Messages API call and matches on `block.type`. A `"tool_use"` block is reported by `block.name`, and a `"text"` block by `block.text`.

The pattern suits interleaved thinking, Claude's reasoning between tool calls, where a response from a model such as Claude Opus 5.6 can open with thinking about a tool result. Request `thinking={"type": "adaptive", "display": "summarized"}` to read it.